Reads and changes in the Claude Tag API depend on separate key scopes: a read needs `read:claude_tag`, and a change needs `write:claude_tag`. A key without the scope for the endpoint being called is refused with status `403`, so switch to a key that has it. The response identifies this case with the error code `api_key_scope_missing`. The Claude Tag API is a beta available only to Claude Enterprise organizations.